**Q: I assumed a self-hosted runner keeps its host's configuration entirely to itself. Does it report any of it to Anthropic?**

It reports some of it. Claude Code 2.1.337 (December 4, 2026) changed self-hosted runners to tell Anthropic's service about certain choices made on their host. A runner tells the service when its host does any of the following:

- asks for another model provider
- defaults to plan mode or accept edits mode
- bans auto mode in managed settings

So if your host defaults to plan mode, for example, or its managed settings forbid auto mode, the change meant that the runner passes that fact to Anthropic's service.